**Q: How would we know whether parallel Claude Code sessions are paying off? Just count merged PRs?**

A merge count alone is incomplete. Use leading indicators, which show up early, and a lagging one, which reflects results. The first leading indicator is concurrent sessions per engineer while review quality holds, counted from the OpenTelemetry export. The second is the share of the day spent steering rather than waiting. The lagging indicator is changes merged per engineer per week, read alongside the rework rate determined from the PR history. Both counts come with a quality check: the session number matters only while review quality holds, and merged changes are interpreted together with how much of that work had to be redone.